**Q: Any naming rules to follow before I send changes to the assistant-ui Managed Agents quickstart? I tend to shorten Claude Managed Agents to an acronym.**

Drop the acronym. The CLAUDE.md of the assistant-ui × Claude Managed Agents quickstart (`managed-agents/assistant-ui` in anthropics/claude-quickstarts) says never to use "CMA". Write "Managed Agents" or "Claude Managed Agents", and spell the name out in identifiers and file names as well.

The other naming rule concerns the Anthropic SDK client, which should be called `client` both in code and in docs:

```ts
const client = new Anthropic()
```